**When I work out `remaining` for a Claude task budget after replacing old messages with my own summary, which tokens do I subtract? Should the summary be in there?**

Subtract only what is gone. With the Claude API task budgets beta (header `task-budgets-2026-03-13`), `total` is the advisory token allowance for the agentic loop and `remaining` is the leftover you carry across client-side compaction. Add up the usage of all the messages you have removed from the history so far, then take that from `total`. Anything still in the messages you send stays out of the sum, and that includes the summary you inserted. The server counts those tokens on its own, so including them in your figure would charge them twice.